A wrong role, a wrong ZAK (a credential used in host start flows when needed), a wrong password field or invalid meeting data can leave a Zoom Meeting SDK macOS app showing its interface while failing to join the meeting. Those are the items to check when the UI appears and the join does not go through. The mapping comes from the fast decision tree of the Zoom plugin's Meeting SDK macOS 5-Minute Preflight Runbook.